# How to Work Through a `/feature-dev` Session

These steps follow the README of the Feature Development Plugin (`feature-dev`), which Anthropic publishes in its `claude-plugins-official` repository. The plugin's `/feature-dev` command runs a workflow of seven phases.

1. **Check the prerequisites.** You need Claude Code installed and a Git repository, which the README lists for code review. Your project must already contain code, since the workflow assumes an existing codebase it can learn from.

2. **Write a detailed request.** The README's tips say to be specific, because more detail leads to fewer clarifying questions. A session begins like this:

   ```bash
   /feature-dev Add user authentication with OAuth
   ```

3. **Read what the agents return.** The plugin has three specialized agents: `code-explorer` analyzes existing features, `code-architect` designs architectures, and `code-reviewer` checks for bugs, quality issues and project conventions. The README advises reviewing their outputs for insights about your codebase.

4. **Choose an architecture in Phase 4.** If the options feel overwhelming, the README says to trust the recommendation, which rests on analysis of your codebase. Ask for more explanation if you remain unsure. When in doubt, take the pragmatic option.

5. **Approve implementation.** Phase 5 waits for your explicit approval before it starts building.

6. **Finish the sequence.** Phase 6 is the quality review and Phase 7 is the summary. The README tells users to trust the process and not to skip phases, giving two reasons: every phase builds on the one before it, and every phase serves a purpose.